A print shop's order-quoting bot has a developer who was turned away by Google and used the block page to ask for access. The administrator replies that she can't find the long app identifier she thinks she has to search for.

She doesn't need it. With Claude Models on Google Cloud (Anthropic managed), the client ID search is for adding the Claude Console as a new app. An administrator with the **Service Settings** privilege has two shorter routes from **Security > Access and data control > API controls** in the Google Admin console:

- **Someone requested the app:** click **Apps pending review**, point to the app, and click **Configure access**.
- **The app is already listed:** click **Manage App Access**, point to it under **Configured apps**, and click **Change access**.

Either route continues with the same **Scope** and **Access to Google data** choices as a new app.